Hiro's team turned on suggested fixes for their automated security reviews, yet one pull request came back with no fix and no finding text. He suspected a broken run.

The behavior matches a rule in the ci-review skill, the scan that the GitHub Action of the Claude Security plugin for Claude Code runs. The skill suggests patches only when two conditions hold. The probe file `.git/claude-security-probe.json`, which carries the run's settings, must set `suggest_patches` to `true`. And no finding may hold CWE-798, CWE-259, CWE-321 or CWE-671 in its `cwe_id` or `other_cwe_ids` field.

A single finding with one of those four ids affects the whole review: it shows no finding's text and no fix. The skill also skips the step that explains the findings of the change. With `suggest_patches` set to `true`, those ids are what Hiro should check for.